"System prompt" and "system card" sound alike, yet for Claude Sonnet 5 they name two different documents. The system prompt page, at https://platform.claude.com/docs/en/release-notes/system-prompts/claude-sonnet-5, gives the prompt that Claude Sonnet 5 uses on claude.ai and the Claude apps. The system card, at https://www.anthropic.com/claude-sonnet-5-system-card, covers the model's safety evaluations and deployment decisions.